**Q: Which standard does the Design plugin's accessibility check report against, and what's in the report?**

The `/accessibility` command in Anthropic's Design plugin (anthropics/knowledge-work-plugins) returns a WCAG 2.1 AA compliance report.

```
/accessibility
```

Share a design or a URL, and the audit looks at WCAG compliance, color contrast, screen reader and keyboard navigation. The report lists specific issues, their severity and remediation steps. No integration is required, because the command runs standalone from a description or a screenshot. Two kinds of connection enhance it: the Figma MCP, which links the plugin to Figma, and analytics, which provides real usage data.